**Fallback entry merge rules**

A fallback entry in the Claude SDKs' beta refusal fallback middleware is applied alone to your original request; earlier entries have no effect on later ones.

| Entry field | Result in the retry |
| --- | --- |
| Has a value | Overrides the request's value |
| `null` | Removed |
| Omitted | Request's value kept |

Subfields of `output_config` follow these rules individually. This entry changes the model and drops `speed`:

```json
{"model": "claude-opus-5", "speed": null}
```

On streams, TypeScript, C#, Java and Ruby apply only `model` and `speed`.